Python's `eval` handles tool dispatch in the Claude Cookbook "Tool evaluation" notebook (September 10, 2025, `anthropic` Python SDK, `claude-sonnet-4-6`). It calls the function whose name matches the tool Claude requested and unpacks the request's input as keyword arguments, where `tool_use` is the tool request block from Claude's response:

```python
tool_name = tool_use.name
tool_response = eval(f"{tool_name}(**tool_use.input)")
```

This use of `eval` is for demonstration purposes only. Production code should use a safer dispatch mechanism, such as a dictionary of functions.